**Web search in Claude Tag channels**

Web search in a Claude Tag Slack channel is separate from the channel session's outbound network access, which is deny-by-default, and it works regardless of that access. Claude can therefore answer a question from search results while being unable to fetch the very same page. Enabling web search in claude.ai admin settings doesn't open network access for channels, so that setting is not a fix for a blocked host.